`--fps60` is an optional flag that applies a ×2 multiplier to the cost of `topaz-video-upscale`, QuickDesign's Topaz video upscaler. The QuickDesign skill in the claude-plugins-community repository says to use it only if downstream playback is genuinely 60fps, because most social platforms are 30fps and the bump is wasted there. For short-form social video, the skill advises staying at native 24/30fps unless the platform requires otherwise. The flag appears in the skill's cost check:

```bash
quickdesign cost topaz-video-upscale -d 24 -r 4k --fps60
```